**`total_input_tokens`: a sum you compute yourself**

`total_input_tokens` is the full number of input tokens that a Claude API request with prompt caching processed. You obtain it by adding three fields from the response's `usage`:

```text
total_input_tokens = cache_read_input_tokens + cache_creation_input_tokens + input_tokens
```

The first term covers tokens retrieved from the cache, the second covers tokens written to a new entry, and the third covers tokens after the last cache breakpoint. Keep all three in view when reasoning about costs and rate limits, since effective caching typically leaves `input_tokens` far below the total.